Proving your identity to Claude in Microsoft Foundry can be done in two ways, and the model you call can decide which. One way is a key taken from your deployment in the Foundry portal, known as API key authentication. The other uses an access token issued by Microsoft's identity service. When the model is one of the Claude Mythos models, take that second route: Microsoft Entra ID tokens.